**An old anti-markdown clause meets Claude Fable 5.1**

*For two model generations our system prompt has said "never use bullets or bold." Carrying it to Claude Fable 5.1 seems harmless, since Claude loves markdown, right?*

That was true of earlier models, which overused bullets and bold in chat. Claude Fable 5.1 tends the other way: it bolds less and is less inclined to use headers, lists or quotation marks. Either delete the clause or replace it with a rule about when formatting fits. A good rule covers three cases. Lists and bullets are fine when someone asks for them or when multifaceted content reads more clearly that way. A person who explicitly requests minimal formatting gets no bullets, headers, lists or bold. Conversational, personal or emotional exchanges stay in plain prose.